**Evaluation-driven development for Agent Skills**

Evaluation-driven development is a five-step method for writing an Agent Skill, the `SKILL.md` instructions that Claude loads when relevant:

1. **Identify gaps:** run Claude on representative tasks with no Skill, and document specific failures or missing context.
2. **Create evaluations:** build three scenarios that test those gaps.
3. **Establish baseline:** measure Claude's performance without the Skill.
4. **Write minimal instructions:** add just enough content to address the gaps and pass the evaluations.
5. **Iterate:** run the evaluations, compare with the baseline, and refine.